The claude-md-improver skill, from the CLAUDE.md Management plugin in anthropics/claude-plugins-official, declares in its description when it should be used: whenever a user asks to check, audit, update, improve or fix CLAUDE.md files. The description adds two trigger phrases, "CLAUDE.md maintenance" and "project memory optimization". Its frontmatter also names the five tools it works with:

```
name: claude-md-improver
tools: Read, Glob, Grep, Bash, Edit
```